No Helm chart was used at this weather-data company: the platform group wrote its own manifests for the server behind its forecast-summary agents. The server pod carries a service account token, and the group would like HashiCorp Vault to accept that token as the login.

That is the one case for the `kubernetes` login method in self-hosted Claude Managed Agents. It is only for a Kubernetes install of your own whose server pod has a service account token.

```yaml
secret_store:
  type: hashicorp_vault
  address: https://vault.internal:8200
  prefix: cma-server/prod/
  kubernetes: { role: cma-server }
```

The Vault Kubernetes role must be bound to the server's namespace and service account, not to `cma`, which is the sandboxes' namespace.

The method doesn't work with the server Helm chart, because the chart gives the server's pods no such token. A chart install can use `approle`.